**Connecting your own functions to Claude API responses**

An application may have a function, such as a weather lookup, that should contribute to a reply from the Claude API. The developer describes the function with a JSON schema. When a call is appropriate, the response carries instructions naming what to call and with which parameters, instead of ordinary text. The schema informs both decisions: when the function is used and how. This feature is called tool use, and it is available through the Anthropic Java SDK.